The operations lead of a bicycle manufacturer wants a chart of project creation across the company's whole time with Claude. The developer's query returns nothing for the first year, even though staff were clearly active then.

That gap is expected. The Compliance API Activity Feed, the log of who did what and when, does not record retroactively. Its earliest possible point is the moment the Compliance API was first enabled for the organization, and older activity is never backfilled. The chart should therefore start at the enablement date.

A few older entries can still turn up. If the organization is enrolled in Access Transparency, those events are recorded even while the Compliance API is off, so some may predate enablement. The developer should not treat the oldest event in the feed as the start of full coverage.